**Classifier run reached its budget in Claude Approvals**

*Classifier results says a run reached its budget. No answer. Options?*

You have two. One is to split the pull request. The other is to raise the classifier's `time` or `cost` value, which works only if that value is still under its maximum. A value already at its maximum can't go higher, so if both are at their maximum, splitting the pull request is the remaining fix. This applies to classifiers in Claude Approvals, the check on GitHub pull requests that reports who still has to approve. The reason for the missing answer appears under **Classifier results** in Claude's comment on the pull request, and you should also read the title of the **Claude Approvals** check.